A quick, ad-hoc exchange between Model Context Protocol (MCP) contributors belongs on Discord. When a topic needs structure and length, it goes to GitHub Discussions, while a bug report, feature request or other actionable task goes to GitHub Issues. A security-sensitive issue is handled differently, by following the separate process in `SECURITY.md`. This split into three primary channels plus a security process comes from SEP-994, created on 2025-07-17.